Two-step verification by text message, which makes Claude ask for a texted six-digit code at sign-in, can signal a problem when the account holder didn't set it up or doesn't recognize the number it uses. Either situation means someone else may have access to the account. The user should report it to Claude's Support team through the message icon at the bottom right of any Help Center page. Support can't sign the user in without a code in this case either.